An engineering manager is deciding whether her team should port a Python library by following written translation rules or let a developer rewrite it freely. She would like to see both approaches applied to the same file, side by side.

Anthropic's code-migration-kit-with-claude-code repository keeps such a comparison at `examples/run1-toml/diff-report.md`. It is a preserved artifact of the kit's first dogfood run, which migrated toml 0.10.2 (a PyPI package, MIT-licensed, by uiri and contributors) from Python to TypeScript. The report compared two translations of `toml/encoder.py`. Translation A was made by following the rulebook, the run's written set of translation rules. Translation B was a scratch baseline written independently. The run1-toml folder holds run artifacts rather than runnable demos, so she should read the report as a record of that run.